**How MCP tunnels work**

MCP tunnels, which link Claude Managed Agents to Model Context Protocol (MCP) servers in a private network, rely on a lightweight gateway that the customer deploys. The gateway makes a single outbound connection. No inbound firewall rules are needed, no public endpoints are needed, and traffic is encrypted end to end. Anthropic described this design when it released MCP tunnels in research preview on May 19, 2026.